# Review checklist: names that belong to the MCP Events extension

Use this list when reviewing an MCP server, SDK or custom extension that adds its own methods, filter fields or headers. SEP-3415 (created 2026-10-05, status Final) defines the Events extension, through which clients subscribe to upstream happenings, and it reserves several identifiers for that extension. The proposal records the accepted design, so confirm against the current specification.

1. **Method names.** Does the change add an unrelated method starting with `events/`? That prefix is reserved. The extension's own methods include `events/list`, `events/poll`, `events/stream`, `events/subscribe` and `events/unsubscribe`.
2. **Notification names.** The prefix `notifications/events/` is reserved as well.
3. **Labels.** `io.modelcontextprotocol/events` belongs to Events.
4. **Filter fields.** In the notification filter of `subscriptions/listen`, the field `eventsListChanged` is set aside for this extension.
5. **HTTP headers.** `X-MCP-Subscription-Id` is reserved.
6. **Well-known paths.** `/.well-known/mcp-webhook-receiver.json` is reserved.

For quick searching:

```text
events/
notifications/events/
io.modelcontextprotocol/events
eventsListChanged
X-MCP-Subscription-Id
/.well-known/mcp-webhook-receiver.json
```

One more check applies to code that implements Events itself. Look at which Events notifications it sends over `subscriptions/listen`, the shared stream for server notifications. Only `notifications/events/list_changed` travels there, since it carries no per-subscription state. If the change delivers pushed event occurrences on that shared stream, ask the author to move them to `events/stream`, the dedicated request for push delivery.